Core Maintainers steer the specification and the overall direction of the Model Context Protocol (MCP) project. They can veto a Maintainer's decision by majority vote, resolve disputes, and appoint or remove Maintainers, who are the stewards of specific areas such as SDKs. Although Core Maintainers have admin access to all MCP repositories, they follow the same pull-request workflow as outside contributors.